**What `"pause_turn"` signals about a dangling advisor call**

`"pause_turn"` is the `stop_reason` a Claude Messages API response carries when the executor model has issued a call to the beta advisor tool (`advisor_20260301`) that has not yet run. The response then holds a `server_tool_use` block with no result. This applies only when no client `tool_use` block is awaiting your result in the same turn. The advisor model runs once the paused turn is resumed.